**An official reference for the Carbone templating language**

Complete knowledge of the Carbone declarative templating language is what one entry in the Claude plugin marketplace says it supplies to Claude. That knowledge, as the entry describes it, runs from tags through loops and conditions to formatters, aggregators and the output formats that Carbone supports. The entry is the Carbone Skill, and its marketplace page identifies it as the official Carbone templating reference.